**Specification: lint rules for `multiagent` blocks in a configuration repository**

A team stores its Claude Managed Agents definitions (beta, header `managed-agents-2026-04-01`) in version control and wants automated checks for blocks of type `multiagent_20261001`. Definitions aimed at Amazon Bedrock are out of scope, since only `coordinator` is accepted there.

*Terms.* A predefined agent is created beforehand and brings its own model, system prompt, tools, MCP servers and skills. An inline agent is unsaved and borrows the model, tools, MCP servers and skills of the agent the session runs.

**Rule A (error): inline off with nothing listed.** Check `subagents` and `workflows` separately, as each has its own `inline_agents` value, enabled by default. Wherever it is `{"type": "disabled"}`, that setting's `predefined_agents` needs at least one entry. A missing list counts as empty, and the API answers with a 400 error. For updates, lint the resulting configuration, because that is what the server evaluates.

**Rule B (warning): labeled "restricted" but still open.** Flag a definition that fills `subagents.predefined_agents` and changes nothing else. Such an agent may still delegate to inline agents, and dynamic workflows, which run many agents in the background, remain enabled until turned off.

**Rule C (warning): specialist not listed.** If a design calls for a helper with a distinct model or toolset, require a predefined entry. Inline agents cannot supply one.

**Passing fixture.** This block confines workflows to one pinned version of one agent and satisfies Rule A:

```json
{
  "multiagent": {
    "type": "multiagent_20261001",
    "workflows": {
      "type": "enabled",
      "inline_agents": { "type": "disabled" },
      "predefined_agents": [
        { "type": "agent", "id": "agent_01Lm4cV8yQ2tNs7XbKdR5h", "version": 2 }
      ]
    }
  }
}
```

**Failing fixture.** Remove the single entry from that list, and Rule A must fire.